To label a prompt argument for end users, including those who don't know the domain's jargon, an MCP server on the 2026-07-28 schema can supply a human-readable string meant for UI display. That string goes in the optional `title` field of `PromptArgument`. Without it, a client should show the argument's `name`. The Model Context Protocol handles `Tool` objects differently: for a tool, `annotations.title`, if it exists, is preferred over falling back to `name`.